**Async tools in the Anthropic Java SDK 3.19.0**

Async tools arrived in the Anthropic Java SDK (anthropic-sdk-java) with version 3.19.0, released on 2026-12-09. The feature introduced three new names to the SDK's API surface: a `status` field on tool results, a tool called `wait_20261101`, and the capability entry `capabilities.async_tools`. Java code that refers to any of these three through the SDK needs version 3.19.0 or a later one.